**Q: Inputs for looking up an Anthropic federation rule in Terraform?**

The `anthropic_federation_rule` data source in the Anthropic Terraform provider has two optional arguments. `federation_rule_id` is a string holding the rule's ID. `find_one_by` is a nested attribute with two optional fields: `issuer_id`, which filters to rules referencing that federation issuer, and `include_archived`, a boolean that includes archived resources and defaults to false. A federation rule is the authorization rule binding an external OIDC identity to Anthropic.

```hcl
data "anthropic_federation_rule" "by_id" {
  federation_rule_id = var.federation_rule_id
}

data "anthropic_federation_rule" "by_issuer" {
  find_one_by = {
    issuer_id        = var.issuer_id
    include_archived = true
  }
}
```

The second lookup sets `include_archived` explicitly, since archived rules are left out by default.